`pause_turn` resumes need an upper bound, for example 5, so that client code cannot loop forever. A resume is the request sent after the Claude API pauses a turn at its server-side tool iteration limit. An agent loop that already appends the paused response and sends the request again does not require a dedicated resume block, yet the cap applies to it as well.